Add up every parameter absent from `required` in a request's strict tool schemas, then include those in its JSON output schemas. For Claude Fable 5.2 the sum may not pass 24. A JSON output schema with 10 such parameters leaves 14 for the strict tools, and four strict tools with six apiece would consume the whole allowance by themselves. This sum is what the optional parameters limit measures in structured outputs on Claude 5.5 and earlier models, Claude Mythos Preview included.